**Custom skills: do they migrate to a Team org?**

They don't. Skills have no migration path when a personal Claude account moves into a Team or Enterprise organization, and any custom skills left in the personal account are deleted with it after it closes. Download the ones you want while you're still in the personal account:

1. Go to Customize > Skills.
2. Click the skill to open it.
3. Click "..." and select "Download."

Do this for each skill you want to keep, and finish before you click "Move now," since the closed account can't be opened afterward.